Free-form customer messages are often hard for traditional ML (machine learning) models, which need extensive feature engineering to deal with unstructured data. An alternative is to classify each ticket by what it says and the context in which it says it, with no reliance on a strict ontological structure. For support queues full of complex, unstructured text, that approach is available through Claude and its advanced language understanding.